A brand kit comes before any video in the workflow of one Claude plugin for video production. The user's kit is built as the first step, and the branded explainers, demos, tutorials, launch clips and reels are made afterward. This ordering belongs to Video Creation Skills, listed in the Claude plugin marketplace on claude.com.